**Q: I'm on Linux with GNOME, and Claude Code's animations all seem frozen since the last update. Claude still answers fine. What did I break?**

Probably nothing. Claude Code 2.1.354 (December 21, 2026) changed most animations to hold still on Linux when GNOME is set to reduce motion, so Claude Code is following your desktop preference. The change covered most animations, not all of them. To bring the movement back, open `/config` in Claude Code and turn off "Reduce motion". Version 2.1.353 (December 18, 2026) had made the matching change for Macs with the Reduce Motion setting on, and the same `/config` option restores the animations there.